**We moved a workspace from EFS over to Legacy ZDR. Does it keep Cyber Verification Program access?**

Only with a data retention exemption that covers the program, meaning Anthropic's authorization to use Claude Fable or Claude Mythos models under Legacy ZDR. Lacking that, a Legacy ZDR workspace has no access to the Cyber Verification Program, and having previously used Enterprise Frontier Safeguards (EFS, in beta) doesn't carry anything over. You will see two effects. Requests from the workspace are handled with standard cyber safeguards, and the Claude Mythos models that come with the program aren't available to it. Your Anthropic account team can tell you whether an exemption you hold covers the program.